`projectCoordinatorEnabled`, off by default, was added for third-party (3P) deployments in Claude Desktop v18.57950.1 (2026-12-08). Setting it to `true` gives Cowork projects a main chat: people ask there for what they need, and Claude starts threads that work at the same time and reports back. With the key off, main chats from version 18.57950.0 can still be read, but they take no new messages.